A sales manager is preparing a territory plan and needs a count of large, recently signed customers in one city, but he cannot write database queries. At Brex, the answer is Brex Explorer, which Sumeet Marwaha's Data & Analytics team built to make data accessible to everyone at the company, not just SQL experts. It is a text-to-SQL interface, meaning it turns an ordinary question into a database query, and it is powered by Claude Code and MCP servers. Anthropic's October 2025 article gives a question a sales manager can ask in plain text: "How many customers exist with over $10 million in their Brex account in Jacksonville, Florida and were onboarded in the last year?" Brex Explorer translates the query, runs it and summarizes the results.